**MCP Python SDK: what it does for tool definitions**

The official Python SDK for the Model Context Protocol (MCP) simplifies building an MCP server, a program that offers tools for Claude to call. Developers write each tool as a Python function and mark it with a decorator, which in version 1 of the SDK is `@mcp.tool`. From that function, the SDK generates the complete tool schema: the structured description that Claude needs to understand when and how to use the tool. No complex JSON schema has to be written by hand.